**Q: Where do new graders go in the Eval-Driven Agent Development workshop?**

They go in `src/graders.ts`, the file that holds the eval graders in this workshop from anthropics/cwc-workshops. The workshop's CLAUDE.md tells Claude to add more graders there when asked and to treat that file as the default place for new ones.

Two nearby paths are handled differently. The eval runner is `src/eval-runner.ts`, and it should not be modified during the workshop. The files under `src/graders/...` are solution graders, which Claude is told not to import unless asked. CLAUDE.md notes that such a request may come at some point, when the predefined graders are imported so that everyone is on the same base.